Plugins, connectors and skills moved to a single sidebar destination in Claude's new look, alongside other features that come with a person's plan. That destination is Explore. Someone on a paid plan who wants scheduled tasks opens it and chooses Scheduled. The new look applies to Claude on the web and Claude Desktop, is in beta, and is gradually reaching Free, Pro, Max and Ultra accounts.